**Q: Set `CLAUDE_AUTOCOMPACT_PCT_OVERRIDE` in my Claude Code cloud environment. Nothing changed. Typo on my end?**

Even with the name spelled correctly, that key has no effect there. A Claude Code cloud session sets some variables on its own when it starts, and `CLAUDE_AUTOCOMPACT_PCT_OVERRIDE` is one of them. The value the session assigns overrides whatever you entered in the cloud environment's **Environment variables** setting.

Starting a new session won't help either, because each cloud session sets the variable at startup. You can remove the line from the environment, since it does nothing. Ordinary entries such as `LOG_LEVEL=debug` are read into the session as environment variables.